**`CLAUDE_CODE_TMPDIR` after a disk-full error**

The `CLAUDE_CODE_TMPDIR` environment variable offers a way past Claude Code's disk errors without deleting anything. Claude Code saves Bash and PowerShell output under its temporary directory, and messages such as `Disk full:`, `Disk quota used up:`, or `Nearly out of inodes:` concern the volume holding it. Set `CLAUDE_CODE_TMPDIR` to a directory on a volume with room, restart Claude Code, and have Claude run the command again.